**Comparison: what Claude Fable 5 contributes and what Hebbia's step-by-step design contributes**

Hebbia, which builds diligence software for financial professionals, relies on both a capable model and a structured workflow. Its July 2026 account describes each.

| | The model (Claude Fable 5) | The workflow design (Hebbia) |
|---|---|---|
| What it does | Keeps every part of a request in view, prompts its own sub-agents and tools so the right facts come back, and grounds each claim in its source document rather than inferring it, according to researcher Joe Renner | Breaks a job into smaller, repeatable, checked steps rather than a single model run |
| What was reported | On open-ended analysis in Hebbia's testing, it reasoned from a wider cross-section of the data and reached conclusions the team thought worth a closer look | A CEO pitch deck job codified in Hebbia's Matrix product as deterministic agentic steps |
| Status in July 2026 | Tightens the deck job further, according to founding product manager Divya Mehta | Hebbia was adopting the Claude Agent SDK to compose jobs this way |

The pitch deck shows the two working together. By Hebbia's account, a junior banker needed 2-3 days for it before AI. The time to a first draft shrank by 12 to 24 hours in the pre-Opus days, and earlier Opus models on Hebbia brought the end-to-end job to about a day. Once it was codified in Matrix, the final deck, financial model and internal research took a couple of minutes.

Hebbia's position is that decomposing work into steps still matters "no matter how brilliant the model is." The reason is control: firms want to decide which documents feed an analysis and how each step is built.